**Will a 600k-token transcript archive fit in Claude Opus 4.5 on Bedrock?**

*A podcast producer, fairly new to this:* I'd like to load years of episode transcripts, about 600k tokens, into one prompt through Amazon Bedrock's `bedrock-runtime` endpoint. I heard Claude handles a million tokens.

**Answer:** Claude Opus 4.5 won't hold it. On `bedrock-runtime`, its context window, the amount of text a request can work with, is 200k tokens. Claude Opus 4.1, Claude Sonnet 4.5 and Claude Haiku 4.5 share that 200k-token size.

The million-token figure belongs to newer models: Claude 4.6 and later have a 1M-token context window on this endpoint. An archive of 600k tokens needs one of those, such as Claude Opus 4.6. Bedrock separately caps each request payload at 20 MB.